**The 10-minute token in a Claude sign-in**

One token in the sign-in with Claude beta expires 10 minutes after it is issued: the ID token, whose `iat` and `exp` claims record those two times. Because it is a signed JWT whose claims describe the person, validation comes before any use of its contents. Expect the app's own client ID in `aud` and `https://identity.anthropic.com/users` in `iss`. Code that reads claims should allow for the smaller set present when the token came from a refresh.